# Briefing: What GleanMark Lets Claude Reach

**Data covered.** By its own listing's account, the GleanMark plugin opens the U.S. trademark record to Claude on a live basis. That record comprises over 14 million filings at the USPTO (United States Patent and Trademark Office), together with proceedings of the Trademark Trial and Appeal Board, abbreviated TTAB, and Board opinions.

**Two levels of access.** Anyone can do public research without creating an account. Signing in with a GleanMark account adds two abilities, both bounded by the user's plan: Claude can run knockout searches, and it can read the portfolios, clients and deadlines that belong to that user.

**Tools for checking and analyzing.** Availability is the subject of `check_brand_availability` and `check_domain_availability`, while `compare_marks` is named for comparing marks. Three tools carry the `analyze_` prefix: `analyze_ttab_proceeding`, `analyze_prosecution_history` and `analyze_portfolio_risk`.

**Tools for looking things up.** Many of the plugin's tools begin with `get_`. Those named for clients include `get_client_portfolios` and `get_client_ttab_activity`. Correspondents have a pair as well, `get_correspondent_marks` and `get_correspondent_specialization`. For questions of title, citation history, classes and fame, the plugin lists `get_chain_of_title`, `get_cited_mark_history`, `get_class_relationships` and `get_fame_profile`.

**Adding it.** GleanMark's listing page on claude.com has an "Add to Claude" link.